**Fetching an agent's configuration through Google Cloud**

Nadia's company reaches Claude through Google Cloud (Anthropic managed). She wants to inspect an agent that runs unattended, and she knows her project and workspace IDs but not where they belong in the request.

On this platform both IDs go in the URL path. Get Deployment, part of the Managed Agents beta, retrieves the deployment (a configured instance of an agent) from `claude.googleapis.com`, authenticated with a gcloud access token:

```bash
curl https://claude.googleapis.com/v1/projects/$ANTHROPIC_GOOGLE_CLOUD_PROJECT/locations/global/workspaces/$ANTHROPIC_GOOGLE_CLOUD_WORKSPACE_ID/invoke/v1/deployments/$DEPLOYMENT_ID \
    -H 'anthropic-version: 2026-10-21' \
    -H 'anthropic-beta: managed-agents-2026-04-01' \
    -H "Authorization: Bearer $(gcloud auth application-default print-access-token)"
```

The project follows `projects/`, the location is `global`, and the workspace follows `workspaces/`. After `invoke` comes the usual `/v1/deployments/{deployment_id}` path. The bearer token is the output of `gcloud auth application-default print-access-token`.